**From a file on disk to a Claude vision request**

A script has `image.png` in its working directory and needs Claude Opus 5.6 to look at it. Before the Anthropic Python SDK call, the file has to become base64 text. The script reads it in binary mode, passes the contents to `base64.standard_b64encode`, and decodes the output as UTF-8. The resulting string, `image_data`, fills the `data` field of a base64 image block.

```python
import base64
import anthropic

client = anthropic.Anthropic()

with open("image.png", "rb") as f:
    image_data = base64.standard_b64encode(f.read()).decode("utf-8")

response = client.messages.create(
    model="claude-opus-5-6",
    max_tokens=16000,
    messages=[{
        "role": "user",
        "content": [
            {"type": "image", "source": {"type": "base64", "media_type": "image/png", "data": image_data}},
            {"type": "text", "text": "What's in this image?"}
        ]
    }]
)
```